When an organization pays for its Claude Team plan in a currency other than US dollars and wants to upgrade to Enterprise, the way to do it is to get in touch with Anthropic's Sales team. USD is the billing currency of every Claude Enterprise plan, and choosing a self-serve plan or a sales-assisted plan makes no difference to that.